`modernize-verify`, a command in the Code Modernization plugin for Claude Code, gives each modernized module one of three verdicts on whether it behaves like the legacy code: PROVEN, PARTLY PROVEN or NOT PROVEN. A script computes the verdict and lists the reasons for it. When a module comes out PARTLY PROVEN or NOT PROVEN, the command tells Claude to take those reasons in order and turn each one into a command the user can run as the next step.